**Q: Three people piloting our Claude Linked billing app linked their organizations as test users. Will they have to link again once Anthropic makes a decision?**

They won't. Test users, the people you name who can link before the app is live, keep their connections while the status is **In review**, after a **Not approved** result, and after approval. What differs is your control over the list. During the review and after **Not approved**, you can still add and remove test users in the Claude Console; removing someone ends every connection they approved. After approval, the Console hides the **Test users** list. Linked billing is a feature of Claude Platform OAuth, which is in beta.